Lena plans conferences, and her decks keep coming out in the corporate look when she needs the events look. She tries to delete the corporate entry from her settings and finds she can't. Both entries are her organization's design systems in Claude Desktop on third-party (3P), brand folders that an admin supplies. **Settings > Design systems** marks them **Org default** or **Organization**, and users can't update or remove them.

She has two options that work. She can choose her own default, so the events brand applies to her requests from then on. Or she can keep the default and name the events design system when she asks for a particular deck. When a user asks for a design or a deck, Claude uses the default or the one requested.